**`healthy` in the External Storage status**

`healthy` is a read-only boolean on the `anthropic_beta_external_storage` resource of the Anthropic Terraform provider. It appears in three places: `status.active`, `status.available` and `status.draining`. The value says whether the storage bucket passed its latest recorded check. It can stay `true` after the bucket stops working, so don't use it for monitoring.